**Where's the employee's email in a Claude Academy enrollment record? I looked for a top-level email field and found nothing.**

It's nested inside `actor`, the object that identifies whose enrollment it is. A record from `GET /v1/organizations/academy/enrollments` holds something like this:

```json
"actor": {
  "email_address": "user@example.com",
  "type": "user_actor",
  "user_id": "user_01WxYzAbCdEfGhJkMnPqRsTu"
}
```

Read `actor.type` first, and only use `email_address` and `user_id` when it equals `user_actor`, because other actor types can be added. Also expect `email_address` to be null for a member with no verified address.

The endpoint works for Claude Enterprise organizations with an Admin API key scoped to `read:academy`, but not for Claude Platform (Claude Console) organizations or ones with HIPAA readiness enabled.